During matches, a sports app writes live play summaries through the Claude API on Priority Tier. Its alerting watches the general `anthropic-ratelimit-*` headers, and the developer wants a warning tied specifically to the app's Priority Tier token allowance before the final whistle rush.

A separate set of six response headers exists for Priority Tier only:

```
anthropic-priority-input-tokens-limit
anthropic-priority-input-tokens-remaining
anthropic-priority-input-tokens-reset
anthropic-priority-output-tokens-limit
anthropic-priority-output-tokens-remaining
anthropic-priority-output-tokens-reset
```

The two `-limit` headers give the maximum Priority Tier input or output tokens allowed within any rate limit period. The `-remaining` headers say how many are left before being rate limited, rounded to the nearest thousand. The `-reset` headers carry an RFC 3339 time at which the limit is fully replenished.

The alert can fire when either `-remaining` value drops under a threshold that the team picks. Shared code that also serves traffic outside Priority Tier shouldn't depend on these headers.